# New credential errors in the Anthropic TypeScript SDK v1: questions and answers

Version 1.0.0 of `@anthropic-ai/sdk` is the first to use Claude API version `2026-10-21`, and it rejects several setups that v0 tolerated.

**Why does my constructor throw a `TypeError`?**
It received more than one of `apiKey`, `authToken`, `credentials`, `config` and `profile`. A single `withOptions()` call has the same limit. Options set to `null` or `undefined` are not counted.

```typescript
// v0 sent the API key and ignored `credentials`; v1 throws a TypeError
const broken = new Anthropic({ apiKey, credentials });

// Keep only the one you mean to use
const client = new Anthropic({ credentials });
```

**Why does the first request fail with an `AnthropicError` when the client was built without complaint?**
Check `ANTHROPIC_PROFILE`. If it names a profile that doesn't exist, v1 throws at the first request, whereas v0 skipped the missing profile. Calling `loadConfig()` with no argument uses the client's credential order and throws this error too.

**Why does a platform client throw an `AnthropicError` about an option?**
The AWS, Bedrock and Foundry clients and `AnthropicVertex` now refuse any credential option that they don't authenticate with. `AnthropicGoogleCloud` already behaved this way. Two related changes throw nothing: `apiKey: null` on the AWS and Bedrock clients clears the key so that requests are signed with AWS credentials, and `AnthropicBedrock` stores its key in `client.apiKey`, where v0 used `client.authToken`.

**There is no error, so why is my on-disk profile ignored?**
When no credential is passed in code, v1 ranks the workload identity federation variables above the active profile on disk, reversing v0. A profile named in `ANTHROPIC_PROFILE` ranks ahead of those variables, so name yours there.